**Prompt-grader agreement**

Prompt-grader agreement is the check that an eval's grader rewards what the prompt asks for. The grader is the function that turns an output into a score: an exact match, a unit test, an end-state check or an LLM judge. In evals of Claude applications, two kinds of drift are common. The prompt says "at least X" while the grader passes only strictly more than X, or the prompt asks for an explanation while the grader checks only the number. Either mismatch penalises models that follow instructions.